Deciding where an agent's logic should live, whether in a tool, a skill, or a subagent, was the topic of a 45-minute workshop slot on the Code w/ Claude 2026 Tokyo agenda. That slot was set to begin at 14:00 and end at 14:45 Japan Standard Time. Anthropic's Karan Sampath was the listed speaker, and the session's title was "Tool, skill, or subagent? Decomposing an agent that outgrew its prompt."